A school's classroom kiosk will let children type a geography question and see an answer. The volunteer building it in TypeScript has installed `@anthropic-ai/sdk` and wants the smallest call that gets a reply from Claude.

That call is `client.messages.create` in the Claude API TypeScript SDK. A basic request carries three fields: `model` picks the model, `max_tokens` caps the length of the output, and `messages` holds the conversation as entries with a `role` and `content`.

```typescript
const client = new Anthropic();

const response = await client.messages.create({
  model: "claude-opus-5-6",
  max_tokens: 16000,
  messages: [{ role: "user", content: "What is the capital of France?" }],
});
```

The call is awaited. In the finished kiosk, the child's typed question replaces the sample string. The reply arrives in `response.content`, an array of content blocks, and the text is read from blocks whose `type` is `"text"`.